**Storage destinations in the Claude Console**

**Storage destinations** is the area of the Claude Console's Data retention page (https://platform.claude.com/data-controls/retention) where you connect a customer-held bucket for Enterprise Frontier Safeguards (EFS).

1. Select **Organization** at the top of the page.
2. Follow **Connect storage** under **Storage destinations**.
3. In the dialog box, select **Use this storage destination exclusively for one of your customers**.
4. Select the customer's user profile.

Complete step 4 now, since a profile can't be added later.